**Header spoofing in SEP-2243**

Header spoofing means sending HTTP headers that disagree with the request body, so that routing follows one value while execution follows another. SEP-2243, the Model Context Protocol (MCP) proposal created 2026-02-04 for the Streamable HTTP transport, says servers MUST validate that header values match the corresponding body values. It names three things a malicious client could otherwise attempt: routing a request to a less-secured region while executing operations intended for a high-security region, bypassing rate limits by spoofing tenant identifiers, and evading security policies by misrepresenting the operation.